The `/written-consent` skill in the corporate-legal plugin of Anthropic's claude-for-legal repository prepends a separate pre-execution note to each consent draft, and the note is stripped before the consent is signed. Its text reads:

> This is a draft for attorney review, not an executed consent. Executing it binds the entity and becomes a corporate record — a licensed attorney reviews, edits as needed, and takes professional responsibility before it goes out. Do not circulate for signature unreviewed.